Layla's team in Amman writes in Arabic, and she built a mod, an extension that draws its own interface inside Claude Code, to show project notes. To make the Arabic lines look right she had been padding each one with spaces so it ended at the right edge, and the padding broke whenever a line's length changed.

Claude Code 2.1.300, released October 14, 2026, added a `dir` prop on a mod's `Text` element for right-to-left text. Setting it on the `Text` that holds her notes replaces the padding trick. The effect was described for two environments: on Windows and in VS Code's terminal, the rows of that `Text` read in the right-to-left direction and sit flush right. Her colleagues on Windows laptops, and those who run Claude Code in VS Code's terminal, are the ones covered.